The whole stack at a crossword-syndication company is Node, and a developer has started hand-writing a loop that asks for agent work, runs commands and handles shutdown signals.

For self-hosted Claude Managed Agents, the TypeScript SDK's `EnvironmentWorker` already wraps that poll, dispatch and tool-execute loop. Its `.run()` method continues until cancelled, and an `AbortController` supplies the cancellation:

```typescript
import Anthropic from "@anthropic-ai/sdk";
import { EnvironmentWorker } from "@anthropic-ai/sdk/helpers/beta/environments";

const environmentKey = process.env.ANTHROPIC_ENVIRONMENT_KEY!;
const environmentId = process.env.ANTHROPIC_ENVIRONMENT_ID!;
const client = new Anthropic({ authToken: environmentKey });
const ctrl = new AbortController();
process.once("SIGTERM", () => ctrl.abort());
process.once("SIGINT", () => ctrl.abort());

await new EnvironmentWorker({
  client,
  environmentId,
  environmentKey,
  workdir: "/workspace",
  signal: ctrl.signal
}).run();
```

The environment key, generated in the Console, is used twice: as the client's `authToken` and as the worker's `environmentKey`. By default the worker runs the built-in toolset. The host needs Node.js 22+, `/bin/bash` at that exact path, and `unzip` and `tar` on `PATH`.